**Q: Internal service with no public access, notes that should build up over runs, and lots of PDFs. What does launch-your-agent map those to?**

The launch-your-agent interview guide assigns each to a different part of Claude Managed Agents. An internal-only service that can't be reached from the internet maps to an MCP tunnel. That feature is in research preview, so the skill tells Claude to flag it as an option and not promise it. Knowledge meant to accumulate across runs, such as preferences, past decisions and what worked, maps to a memory store. Inputs that need heavy parsing libraries, whether for PDFs, spreadsheets or specific SDKs, map to the environment's `packages`, installed through pip, npm, apt and similar managers.